**Q: I follow the MCP Financial Services group already. I keep seeing audit topics come up in the Enterprise group too. Do these two groups ever talk to each other, or are they completely separate?**

They are separate groups with acknowledged common ground. The Model Context Protocol (MCP) Enterprise Interest Group (IG) overlaps with the Financial Services IG, abbreviated FS-IG, on several enterprise concerns: compliance, audit and regulated environments. The Enterprise IG's charter provides for coordinating cross-posting and joint sessions between the two. That coordination happens where appropriate, so don't assume that every audit discussion in one group will also appear in the other.